**I've worked in payer contracting for years and I'm new to Claude plugins. A colleague said the Turquoise one could help me see what a payer pays in a particular region. Did she get that right, and what else is it meant for?**

She did. The Claude Marketplace listing for Turquoise, the plugin that links Claude with Turquoise Health's healthcare pricing data, names "understanding what a payer pays in a given geography" as one of its uses. Three others appear alongside it: benchmarking reimbursement rates, sizing markets, and comparing rates across providers and plans. These four uses are the listing's own account of where the plugin is useful. For contracting work, that covers both a regional view of one payer and comparisons among several providers or plans.